**We already have a pile of courses in Articulate. Am I right that the Claude plugin can look through those too, and isn't only for making new ones?**

That is right. The Articulate plugin in the Claude marketplace lets you search and browse your existing courses in addition to starting new training. Its listing names two key use cases. One is creating a training outline, where you describe the topic, goals, audience and depth, and an outline is created in Articulate for you to review. The other is listing trainings, which is the part that concerns the courses you already have.